**Q: What is Claude told to do first when the trade-study-report skill starts, before it touches the matrix?**

In Claude for Manufacturing, the trade-study-report skill first tells Claude to find the plant setup. It does so by running this command from the task's own folder:

```
python3 -I <this skill's folder>/../../shared/scripts/plant_setup.py find
```

The instruction carries a warning never to `cd` into the plugin. After running the command, Claude is to do its `setup_page_first` step, then read the profile at `profile_path` and any rate at `rates_path`, following `../../shared/replies.md`. Loading the matrix of criteria, weights, options and scores comes after that.